"Did people actually use it, or did it just sit in a menu?" A product manager weighing whether to offer Claude inside his own sales tool asks this before committing engineering time. Anthropic's case study on Clay, a platform for RevOps (revenue operations) and growth teams, offers one answer. It reports that within weeks of Clay adding Claude to its platform, Claude 3 Haiku became a top-choice model among Clay customers. They picked it for three jobs: identifying leads, enriching data and generating highly personalized sales messaging. Clay lets its users choose their preferred model, so that result reflected customers' own selections.